`UpdateTheAccountOwner`, `accountManagedDomain` and `accountTrustedDomain` are three operations under the Accounts tag of the Zoom Accounts API. The first updates the account owner, the second gets the account's managed domains, and the third gets its trusted domains. The Zoom plugin for Claude lists them in its Accounts reference with these methods and paths:

```
PUT /accounts/{accountId}/owner            UpdateTheAccountOwner
GET /accounts/{accountId}/managed_domains  accountManagedDomain
GET /accounts/{accountId}/trusted_domains  accountTrustedDomain
```